**Empty or failed special-case TRES Finance reports**

An empty rollup report or an errored cost basis inventory in TRES Finance can trace back to a missing filter. A `ROLLUP_BREAKDOWN` export without `identifier_In` has no content. A `COST_BASIS_INVENTORY` export with zero or several `children_Asset_AssetClass_In` values finishes with `status: ERROR`, since exactly one is required. That report also breaks the normal rule of choosing the query by `entitiesType` and goes through `transaction`. The `tres-report-create` skill in the TRES Finance plugin for Claude Code lists both requirements among its rules.